Support agents at an online furniture store all have the new ticket-triage plugin switched on, since the Owner made it mandatory. Still, Claude can't reach the ticketing system through the connector packaged in that plugin, and the agents wonder whether the rollout failed.

The rollout is one step short. In a Claude Team or Enterprise organization, setting a plugin's availability doesn't add the connectors bundled with it. When a plugin set to **Installed by default** or **Required** includes a connector, an Owner also adds that connector in **Organization settings > Connectors**. After that, members connect it with their own account. For the store, the Owner adds the ticketing connector on that page, and then every agent connects it individually. The plugin's availability for claude.ai and Cowork can stay at **Required** throughout.